When a request to remove a Connector Request Block fails with HTTP status 403, read `error.details.error_code` in the response body. The code listed for this status on Delete Connector Request Block is `sandbox_egress_restricted`. Error handling for `DELETE /v1/organizations/connector_request_blocks/{directory_connector_id}` should also allow for the Claude API's general HTTP errors, since any method can return those. The call sits in the Connectors API, in beta and usable only by Claude Enterprise organizations that have not enabled HIPAA readiness.